**When the text arrives too slowly on screen**

A startup runs a live pair-programming tool in which users watch Claude write long files. Feedback keeps naming the same problem: the answers are good, but the code takes too long to finish appearing. The company is willing to pay more per request if the output comes quicker.

Fast mode on Claude Platform addresses output speed. It delivers up to 2.5 times more output tokens per second, which is the rate at which the response is generated. Two conditions apply. It works only with supported models, so the team needs to confirm that its chosen model is one of them. It also comes at premium pricing, so the extra speed is a trade against cost. The 2.5 figure is an upper bound, and the team should budget with "up to" in mind.